**List Slack Channels and the ID it expects**

List Slack Channels, called once per workspace in a Claude Tag audit, takes Slack's own ID for the workspace and not its `slws_` ID. That value is in the workspace's `slack.workspace_id` field. SDK spellings vary: `slack.workspaceId` in Java, `slack.workspaceID` in PHP, and `Slack.WorkspaceID` in C# and Go. The endpoint is part of the Claude Tag API, which is in beta and open to Claude Enterprise organizations only.